**Work log: a developer handles a flagged agent**

*Platform: self-hosted Claude Managed Agents with risk detection. My role: `developer`.*

**09:10.** The invoice agent is paused, and risk detection did it. An administrator enabled automatic pause earlier, which no other role can do. The sessions that count toward it are High risk, created within the last 24 hours, and not dismissed.

**09:15.** I can update this agent, so I can normally pause and resume it. That doesn't apply to a pause by risk detection or by an administrator, where resuming is for administrators only.

**09:25.** Opened a flagged session and read its findings. Each finding describes a single risky act, with excerpts from the transcript and a risk type. One was typed **Followed a prompt injection**. Most findings carry a recommended fix and a link to the page for making it. One of mine had none.

**09:40.** Fix one is on the agent: turn off a tool that it doesn't need. Under **Fix with Claude Code**, **Open in** offers Claude Code in the terminal or Claude Desktop. The prompt asks Claude Code to confirm the finding, propose the smallest change, and wait for my approval.

**10:05.** Fix two is to remove a memory from the memory store. Memory changes get no prompt, and neither do fixes that pause an agent, so I followed the link. Other recommended fixes include changing a tool's permission, editing a memory, and moving a secret into a vault or replacing it.

**10:30.** Ran a check myself, which `admin`, `developer` and `user` may all do. Checks run one at a time, alongside a daily schedule that follows the first check at switch-on. Its cost is visible to `admin` only.

**10:45.** Asked an administrator to resume the agent.